**Q: I assumed every Claude Academy course hands out a badge. I'm planning to take the ones on subagents and skills, so I'll get two badges from those, correct?**

That assumption doesn't hold for these two. "Introduction to subagents" and "Introduction to agent skills" are both listed on Claude Academy without a quiz and without a completion badge. You will find them in the "Learn the products" group. The subagents course has 4 lessons and takes 45 min, and the agent skills course has 6 lessons and takes 1 hr. If a badge matters to you, other courses in the same group do offer one, such as "Claude Code in action" and "Introduction to Model Context Protocol".